`Validate` checks that a single response object in the Anthropic C# SDK is completely well-typed, right after it arrives. The call is useful because the SDK performs no upfront type check by default. In the rare case that the Claude API returns data that doesn't match the expected type, `AnthropicInvalidDataException` is thrown only when code directly accesses the affected property. With `parameters` as a `MessageCreateParams`, the check is one extra line:

```csharp
var message = await client.Messages.Create(parameters);
message.Validate();
```